Ten tools come with one WeInc plugin for Claude. Five have "design" in their names: `copy_design`, `design_from_screenshot`, `import_design`, `read_design` and `refine_design`. Two mention domains, `check_domain` and `connect_domain`, and the remaining three mention websites: `my_websites`, `publish_website` and `website_details`. Together they make up the tool list of Copy Any Design.